**What's the mechanism for asking a Claude agent "how's it going?" in the middle of a tool-calling run? It has stopped saying anything and I don't know what to search for.**

The term you want is a turn-scoped system message, meaning a system message whose scope is a turn. When a tool-calling agent built on the Claude API has gone quiet, your application can send one that asks Claude for a progress update. Anthropic shows this in the Claude Platform thinking example "Reminding a quiet agent to send progress updates," where the message is paired with a count of the tool-calling steps in which the agent said nothing.